**Allowed domains for cloud sessions under the unified HIPAA configuration**

The allowed domains for Claude Code cloud sessions are set by an Owner once a Claude Enterprise organization has the unified HIPAA configuration applied. They determine which domains a cloud session can reach. A developer who needs another domain, such as a package registry, asks an Owner to allow it by its exact name. Wildcard entries don't help, because cloud sessions skip them. Internal names are skipped as well, for example names ending in `.internal` or `.local`.